**Using campaign clicks and popup conversion rates in Claude**

To plan a next offer, a marketer may want to know which email campaigns drew the most clicks and how popup conversion rates differ from one device to another. Grouping subscribers into segments by their activity, or pausing and resuming an existing popup or form, are related jobs. The marketplace listing for the Poptin plugin for Claude, "Email Marketing & Pop Ups - Poptin", names all of these as things its users can do.